**Where to run the admin CLI when workers are remote**

Picking a machine for `cma-server-admin bootstrap` follows from picking the address that workers will use, because the CLI contacts the self-hosted Claude Managed Agents server at that very address. With workers on a different host, it is the `https` address of the server's TLS proxy, and the CLI's machine must be able to connect to it. With workers next to the quickstart stack, it is `http://127.0.0.1:8400`. Either value goes in the `-base-url` flag.